A dining guide for iPhone already lets Apple's on-device model call a function that finds nearby restaurants. The team now wants Claude to answer harder questions and expects to rewrite that function for a different tool system. No rewrite is needed with Claude for Foundation Models, the beta Swift package that makes Claude a model in Apple's Foundation Models framework on the OS 27 betas.

Client-side tools, meaning code that executes in the app, keep working as they are. A type conforms to the framework's `Tool` protocol and goes into the `tools:` array of the `LanguageModelSession`:

```swift
let model = ClaudeLanguageModel(name: .sonnet5, auth: auth)
let session = LanguageModelSession(model: model, tools: [FindRestaurantsTool()])
```

Here `FindRestaurantsTool` is the team's existing type. Whenever Claude calls it, the framework runs it on the device. The change in their code is the `model:` argument.